A release engineer named Tomás has a script that downloads a Plugin's whole version history, sorts it by timestamp and picks the top entry to work out which one counts as the latest. The script is slow, and he suspects the sorting is unnecessary.

It is. In the response from List Plugin Versions (`GET /v1/organizations/plugins/{plugin_id}/versions`, part of Anthropic's Plugins API for Claude Enterprise organizations), versions arrive newest first, and the first item of the first page is the version that the Plugin's `latest_version_id` refers to. Tomás can send one request without a `page` token and read `data[0]`. Setting `limit=1` trims the response to that single item.

The guarantee covers the first page only. The first item of a later page, fetched with a `next_page` token, is an older version.